**Five PayPal development tasks and their Claude commands**

Five tasks in PayPal development each have a dedicated slash command in the PayPal plugin for Claude. Configuring the plugin is handled by `/setup`. Viewing sandbox setup, credentials and developer dashboard resources goes through `/sandbox`, and viewing sandbox test accounts goes through `/test-accounts`. Making sense of a PayPal API error is the role of `/explain-error`, while diagnosing problems in an integration belongs to `/doctor`.